Anders builds .NET services on Windows and spends his day in the Claude Code panel inside VS Code. He set the variable that should make Claude batch tool calls into scripts, but the panel behaves as it always did.

The panel is the wrong place for Code Mode, the experimental feature in which Claude writes JavaScript that makes the tool calls. Code Mode needs an interactive `claude` session in a terminal, and it doesn't work with the VS Code panel, the Desktop app, or cloud sessions. It also requires the native build of Claude Code and, on Windows, an installation of Git for Windows. With both in place and Claude Code v2.1.323 or later, Anders opens PowerShell and runs:

```powershell
$env:CLAUDE_CODE_EXPERIMENTAL_CODE_MODE = "1"
claude
```

Before his first Code Mode session, Claude Code asks him to confirm, and he selects **Yes, turn on Code Mode**.